The geographic region for a Claude Managed Agents agent's model inference can come from two places. If the agent's model configuration leaves it unset, the workspace's `default_inference_geo` applies to requests. The agent-level value can be read in Terraform with the public beta Anthropic provider (`anthropics/anthropic`), where the `anthropic_beta_agents` data source returns it as `items.model.inference_geo`.

```hcl
data "anthropic_beta_agents" "agents" {}

output "regions" {
  value = data.anthropic_beta_agents.agents.items[*].model.inference_geo
}
```